**Q: I'm estimating runtime charges for Claude Managed Agents by adding up how long each thread was busy. A colleague says that overcounts. Who's right?**

A: Your colleague, whenever threads ran at the same time. Runtime cost is priced on `active_seconds`, a field of the `session.usage` event, which is the session's cumulative usage snapshot. That field counts overlap between concurrent threads only once.

Suppose two threads are each active for 60 seconds over exactly the same minute. Adding them gives 120, but the overlap counts once, so that minute contributes 60 to the session's `active_seconds`. Threads do report their own `active_seconds` in their own `usage`, which helps you see what each one did. For the number behind runtime pricing, use the session's value.